**SAST, SCA and secrets detection for Claude Code**

Static application security testing (SAST), software composition analysis (SCA) and secrets detection can all be made available to Claude within Claude Code. The three are included in the full set of analysis capabilities that Semgrep offers through its MCP (Model Context Protocol) server. Claude reaches that server by way of the Semgrep plugin, which is listed in the claude.com plugin marketplace and makes the connection.